**When to wire up audio, video, participants, chat and share**

An Electron app that handles audio, video, participants, chat and share in a Zoom meeting should bind the matching controllers and events only once it has joined or started that meeting. If the integration also uses raw data or advanced modules, those come afterwards as an optional addition. This placement, steps five and six of seven, is what Zoom's partner-built Claude plugin recommends on its Electron Meeting SDK "Lifecycle Workflow" page.